Giving one group the `auto_install` preference for an organization-owned plugin from Python means passing the group's ID first, without a keyword, and naming the plugin with `plugin_id=`. The other accepted preferences are `required`, `available` and `not_available`. The Plugins API behind the call is for Claude Enterprise organizations only and requires the `write:plugins` scope on an Enterprise Admin API key. In the Python SDK the method is `client.organization.plugins.installation_settings.update`.

```python
import anthropic

client = anthropic.Anthropic()

setting = client.organization.plugins.installation_settings.update(
    "rbac_group_01F3xQqQzXyWvUtSrQpOnMlK",
    plugin_id="plugin_01Hq3vX8kZcN2mB7pR4tY9wL",
    installation_preference="auto_install",
)

print(setting.plugin_id, setting.installation_preference)
```